Responses in a chess-training app need to feel instant, so its developer picked a quick model. A few positions demand deeper reasoning. Her workaround detects a "not sure" phrase in the reply, sends a second request to a stronger model, and splices the two answers together.

The advisor tool on Claude Platform addresses this pattern directly. It involves two roles. The executor is the faster model that is producing the response, and the advisor is a higher-intelligence model. With the tool, the executor can consult the advisor in the middle of generation, while the answer is still being written.

Because the advisor tool is a server tool, it runs on Anthropic's infrastructure and needs no handler code in her application. The quick model stays in place as the executor for ordinary coaching, and the consultation takes over the job that her phrase detector and splicing code were doing.